An engineer at a video studio has an agent that starts long render jobs, and editors want to keep chatting with it while a render runs. She searched the agent's configuration for a switch and found none.

The switch belongs to the session. In Claude Managed Agents (beta, header `managed-agents-2026-04-01`), async tools let the agent keep working and respond while tool calls run. They are turned on by setting `async_tools` to `{"type": "enabled"}` when the session is created. With the Python SDK, given an existing `agent` and `environment`:

```python
session = client.beta.sessions.create(
    agent=agent.id,
    environment_id=environment.id,
    async_tools={"type": "enabled"},
)
print(session.id, session.async_tools.type)  # sesn_01... enabled
```

Reading `session.async_tools.type` confirms the setting, which prints as `enabled`. The field name differs by SDK language: it is `asyncTools` in Java and PHP, and `AsyncTools` in C# and Go.